**Keeping held messages from expiring in a Claude Code `-p` worker**

*Messages to my `claude -p` session vanish after five minutes. How do I keep them? And do messages under `hold` time out too?*

Those are two different cases. Messages held by the inbound default, which Claude Code uses when no `crossSessionInbound` value applies, follow the `dialogExpiry` deadline of five minutes by default. Set it to `"never"` and they stay until the session ends:

```json
{
  "dialogExpiry": "never"
}
```

A message held because you explicitly set `crossSessionInbound` to `hold` has no expiry at all. Claude Code keeps it undelivered and releases it to Claude when an `accept` value later applies. In both cases Claude Code holds at most 100 messages and drops the oldest beyond that.